A consultant delivers long reports to clients, and his page furniture drifts from one file to the next: page numbers move, footers go missing. He wants an example of fixed page rules for Claude to follow.

The PDF standards in the applying-brand-guidelines example skill, a package of brand instructions in the claude-cookbooks repository, assign each element a place. The header has the company logo on the left, the document title in the center and the page number on the right. The footer has the copyright notice on the left, the date in the center and the classification on the right.

Spacing is fixed too. Margins are 1 inch on all sides, line spacing is 1.15, and each paragraph has 12pt of space after it. For the sample Acme brand, main headings are 16pt bold, subheadings 14pt semibold and body text 11pt regular.